The Plugin Developer Toolkit, known by its identifier plugin-dev, is a development toolkit for building Claude Code plugins. It is listed in the claude.com plugin marketplace. Its contents are organized as skills that help a developer create agents, commands, hooks and MCP integrations, and it adds guidance on how a plugin should be structured. The marketplace listing describes that structure guidance, and the toolkit as a whole, as comprehensive.